**Q: I'm about to build my first customer support chatbot on Claude. Should I just start prompting and see how it goes?**

Settle how you'll judge it before you build. Sit down with your support team, define success criteria together, and write detailed evaluations that have measurable benchmarks and goals.

Plan for two groups of criteria. The first measures how well Claude performs the tasks you defined, such as understanding inquiries, giving accurate product information, staying on topic and escalating to a human when needed. The second measures the business impact of using Claude for support, such as customer sentiment, customer satisfaction scores, average handle time and deflection rate, which is the share of inquiries handled without human intervention.